# Briefing: The Pipeline Scripts of the scvi-tools Skill

**Subject.** The scvi-tools skill, found at `bio-research/skills/scvi-tools/SKILL.md` in Anthropic's GitHub repository anthropics/knowledge-work-plugins, belongs to the Bio-Research plugin. It guides single-cell analysis with deep learning models from scvi-tools, a framework that the skill ranks as the leading one for probabilistic models in single-cell genomics.

**Contents.** Seven command-line pipeline scripts sit in the skill's `scripts/` folder. They are modular, so they can be chained together or modified as needed.

| Script | Purpose |
|---|---|
| `validate_adata.py` | Checks data compatibility |
| `prepare_data.py` | Runs quality control, filtering and highly variable gene selection |
| `train_model.py` | Trains any scvi-tools model |
| `cluster_embed.py` | Computes neighbors, UMAP and Leiden clusters |
| `differential_expression.py` | Performs differential expression analysis |
| `transfer_labels.py` | Transfers labels with scANVI |
| `integrate_datasets.py` | Integrates multiple datasets |

**Argument order.** The position of the output directory varies between scripts. Label transfer lists the reference model directory and the query file before it, whereas multi-dataset integration names it first and the datasets afterward.

```bash
python scripts/transfer_labels.py ref_model/ query.h5ad results/
python scripts/integrate_datasets.py results/ data1.h5ad data2.h5ad
```

**Chaining.** The last two steps of the skill's example workflow show scripts running in sequence. Trained data is clustered at resolution 0.8, and differential expression is then computed by Leiden cluster and written to `results/de.csv`.

```bash
python scripts/cluster_embed.py results/adata_trained.h5ad results/ --resolution 0.8
python scripts/differential_expression.py results/model results/adata_clustered.h5ad results/de.csv --groupby leiden
```